**Removing the buffering from streamed tool arguments**

Getting each piece of a tool's arguments the moment Claude writes it requires switching off the step that holds pieces back. In the Claude API that step is JSON validation, which by default waits for every top-level key-value pair to finish. Once it is disabled, the pauses between top-level keys disappear, but malformed JSON can reach the application, which then has to deal with it. The feature that makes this trade is called fine-grained tool calling.